**Walkthrough: a company with no Anthropic organization links a Google Cloud project**

Larkfield Maps uses Claude on Google Cloud and has never created an Anthropic organization. It now wants to link a project. The work has two halves: someone from Larkfield operates Anthropic's Verification Portal, and a project owner runs a short setup in Google Cloud so that Anthropic can verify the project.

**Sorting the projects.** Larkfield's analysts use Claude for data analysis, and its public app uses Claude for customers. A company with both uses keeps them in separate accounts, so Ines confirms that the two workloads sit in different projects. She picks the analysts' project.

**Getting into the portal.** Because no organization exists, Ines creates a free account at https://portal.anthropic.com and selects **Company or organization**. A company whose people sign in to the Claude Console through Google Cloud or AWS would enter differently, by clicking **Open Verification Portal** on the Console's Grants or Programs page (https://platform.claude.com/settings/grants).

**Reading the sidebar.** The name of the current organization appears at the bottom of the sidebar, and a click on it offers a way to select another. Ines checks that it says Larkfield. The check matters because she could neither move the linked project to a different organization nor unlink it by herself afterward.

**Entering the ID.** At https://portal.anthropic.com/linked-accounts she clicks **Link account** and selects Google Cloud. The field takes the project ID, so she sets aside the project number that a colleague had sent her. After **Next**, the portal shows the setup for that project, and she passes the commands to its owner.